`subject_prefix` can accompany or replace the `claims` map in an Anthropic federation rule, and it matches against the subject of the presented token. With Workload Identity Federation for Azure managed identities, setting it to the full 36-character object ID matches that subject only. The reason is that Microsoft Entra `sub` values for these identities are fixed-length canonical GUIDs. This exactness is a property of Entra's subject format, not of `subject_prefix` in general.